Plenty of people register for a growth analyst's developer product, but few get anything running, and he wants to know how another company framed that problem. Vapi, a voice agent platform, had strong signups and soft activation before it built Composer, its Claude-powered setup agent. CEO and co-founder Jordan Dearsley said technical users "could reach a prototype in a day or two." Of everyone else he said, "you were either in a support channel, a sales conversation, or you logged out." Activation depended on documentation, example code and Vapi's field engineering team. This cost Vapi self-serve revenue and pulled engineers into basic setup instead of strategic customer work. Vapi set a concrete goal: get a non-technical user from signup to a working voice agent in under 30 minutes through natural language alone.